**Q: My GKE cluster serves v1beta1 of the sandbox extensions, yet `helm template` on cma-sandboxes prints v1alpha1. Is the chart stuck on the old API?**

It isn't stuck. With `platform` set to `gke`, the cma-sandboxes chart from anthropics/anthropic-cli gives the SandboxTemplate and SandboxWarmPool `v1beta1` where the cluster serves it and `v1alpha1` otherwise. As a result, `helm template` writes `v1alpha1` unless you tell it that the newer version is available:

```sh
helm template cma oci://us-docker.pkg.dev/anthropic-public-registry/sandboxes/charts/cma-sandboxes --version <version> --namespace cma -f my-values.yaml --api-versions extensions.agents.x-k8s.io/v1beta1
```

If you would rather not depend on what the cluster serves, set `gke.sandboxAPIVersion` in your values file. That setting names a version explicitly in place of the automatic choice. This selection behaviour is described for the `gke` platform.